When a task on a remote dev box depends on your Claude account's connectors, keep Claude Desktop connected to that machine. An SSH session runs Claude Code remotely and its task can continue after you go offline or quit Desktop, but the stated condition for account connectors is an active connection. While Desktop stays connected to the remote machine, the connectors from your Claude account work in the session.